**Q: I gave my Claude Managed Agents agent a roster, so it can only ever delegate to those agents. Correct?**

On the older `coordinator` type, yes. On `multiagent_20261001`, not by default. That block has a `subagents.inline_agents` setting, default `{"type": "enabled"}`, which lets the agent also delegate to agents it defines itself. To keep it to your roster, the list in `subagents.predefined_agents`, disable the setting:

```
subagents: {"type": "enabled",
            "predefined_agents": [...],
            "inline_agents": {"type": "disabled"}}
```

Once it's disabled, the roster needs at least one agent or the request is a 400. Workflow runs have their own separate switch, `workflows.inline_agents`. Managed Agents is in beta, and `multiagent_20261001` isn't accepted on Amazon Bedrock.